Claude Code 0.2.105 gave Claude the ability to search the web and moved system and account status to the `/status` command. Some network abilities predated it. In version 0.2.70, network commands like `curl` became available to Claude, Claude could run multiple web queries in parallel, and pressing ESC once immediately interrupted Claude in Auto-accept mode.